**Can I publish a colleague's skill to our organization in Claude?**

A coworker shared a great report-formatting skill with me. It's in my list now, so I assume I can push it out to everyone like any other skill I have.

Having a skill in your list doesn't make it publishable. In Claude Team and Enterprise organizations, three kinds of skills can't be published by you: skills that were shared with you, Anthropic's built-in skills, and skills you installed from your organization's library. The "Publish to org" button won't be visible on those.

Your coworker's skill falls in the first group. If your coworker created it, ask them to publish it, which also depends on an owner having turned on the organization's Publishing setting.